An Owner of a Claude for Enterprise organization, Luis, opens claude.ai/analytics/claude-code expecting to see merged pull requests written with Claude Code. He finds only accepted lines, accept rate, active users and sessions. His company hosts its repositories on GitHub Enterprise Server.

The hosting explains the gap. Contribution metrics, the public beta feature on Claude for Teams and Claude for Enterprise plans that shows pull requests and lines shipped with Claude Code assistance, cover only repositories hosted on github.com. For repositories on GitHub Enterprise Server, the analytics dashboard shows usage metrics only.

Two organization-level conditions have the same effect. Contribution metrics are not available to organizations that have Zero Data Retention enabled or that use customer-managed encryption keys, and their dashboard also shows usage metrics only. Luis can still track adoption with the usage metrics.